Fatima, a QA engineer, has a folder named `my-marketplace` on her laptop with a plugin inside and a finished catalog file. She wants to install from it, but she hasn't yet told Claude Code that the folder exists, and she would rather not upload anything until she has tried it.

A local directory can be registered as a Claude Code plugin marketplace, meaning a directory with a `.claude-plugin/marketplace.json` file that lists plugins. From the directory that holds `my-marketplace/`, she runs:

```bash
claude plugin marketplace add ./my-marketplace
```

In a terminal, the command prints `✔ Added marketplace: my-marketplace (declared in user settings)`. The part in parentheses means the marketplace is recorded in her user settings file. Registering is a separate step from installing, so Fatima next runs `claude plugin install` for the plugin she wants from it.